Initializing the SDK, acting as a Zoom user, and entering external meetings with user attribution are three separate jobs, and the Zoom Meeting SDK has a token for each. The Zoom plugin's bot authentication guide, in Anthropic's knowledge-work-plugins repository, assigns them in order to the JWT signature, the ZAK token and the OBF token. Only the first is mandatory in every case. ZAK is situational, while OBF is listed as "No (required Feb 2026)" under whether it is always required. The guide marks all three as not deprecated.